`description`, `format`, `const`, `itemClass` and `minItems` form the API-enforced group of `#[Constrained]` arguments in the Claude PHP SDK. For structured outputs, where Claude's response follows a JSON schema, these five are sent as part of that schema. One of them has a limit: `minItems` accepts 0 or 1 and no other value.

```php
#[Constrained(description: 'Contact address for replies', format: 'email')]
public string $replyTo;
```

Both arguments in this example go out in the schema. The other group, which covers `minimum`, `maximum`, `multipleOf`, `minLength` and `maxLength`, is validated by the SDK instead.